Marisol runs people operations at a furniture maker and spends most Fridays rebuilding the same leadership slides and policy updates by hand. She wonders whether an AI tool could take on the drafting without taking over her judgment calls.

Claude fits this work once it has access to her team's HR tools and files. It can create documents and decks from the team's own templates, such as an onboarding plan, a policy update, or a leadership readout. It can produce drafts that a manager edits directly or comments on to ask Claude for a change. It can follow the team's policies from files kept in a project, and a routine request such as a quarterly survey readout can be saved as a skill the team runs again. Claude can prepare what a decision needs, but decisions about people stay with Marisol and her team.